**Names and imports in the Anthropic Python SDK**

The `anthropics/anthropic-sdk-python` repository holds the official Python SDK for the Claude API. Its contributor guide, CLAUDE.md, sets rules for how a module spells its names and how it imports others.

The underscore rule depends on the kind of file. In a module that users import from, such as `lib/tools/mcp.py`, only the names that make up the public API go without an underscore, and `__all__` lists them. Every other helper, constant and TypeVar defined at module level takes a `_` prefix. Imported names are the exception and keep their own spelling.

A file whose own name starts with `_` is already marked private, so its functions, classes and constants take no underscore prefix. A second underscore adds nothing, and it makes pyright's `reportUnusedFunction` check fire on helpers that other modules use. TypeVars always keep the `_T` spelling, in either kind of file.

Inside `src/anthropic`, imports are relative, never `from anthropic... import`:

```python
from ..._models import BaseModel
```

They sit at the top of the module. A lazy import needs a comment that gives its reason, for example that it keeps an optional or host-only dependency out of `import anthropic`.

The guide also asks contributors to check for a parent package that re-exports the names they need, before writing one deep import per name. `types/` and `types/beta/` re-export almost every generated model and param:

```python
# deep, one module per name
from ...types.beta.beta_stop_reason import BetaStopReason

# grouped from the parent package
from ...types.beta import BetaMessage, BetaStopReason
```

The deep form is kept for two cases: a name that the parent doesn't export, such as `ParsedBetaMessage`, and an import of the parent that would create a cycle.